**Questions and answers: what existing security practice carries over to AI agents?**

These answers reflect Anthropic's "Zero Trust for AI agents" guide.

**Do traditional input defenses work for agents?**
They do not translate directly. The guide contrasts SQL injection, which has well-defined patterns and constrained input fields, with agent inputs, which are freeform and unpredictable. Simple enforcement rules are insufficient for the latter.

**Is defining an input schema still worthwhile?**
Yes. Expected schemas can still be defined, and they support a technique called spotlighting. Spotlighting relies on the known, previously established schema to help an LLM separate system instructions from user input and treat the user input as less trustworthy.

**Can the same techniques be used on what an agent produces?**
Input sanitization techniques apply to output filtering too, though the goals differ. Sanitizing input shields agents from malicious actors, whereas filtering output is typically used to prevent data loss. Because an organization knows the data it owns and processes, it is best placed to develop patterns that match it.

**Which control reuses existing tooling readily?**
Configuration integrity, the protection of the files that control agent behavior, is described as one of the more straightforward controls to implement. Most organizations already have version control, code review and CI/CD pipelines, and these apply to agent configurations as they do to application code.

**Why do configurations deserve the same rigor as code?**
The guide's reason is that a modified configuration can be just as damaging as a code vulnerability while often being easier to exploit.